**Turning a PDF on disk into a string the Claude API can carry**

A document content block with a base64 source holds the PDF as a string, so a file on disk has to be converted before it goes into a Claude API request. In Python the conversion has three steps: read the raw bytes in binary mode, encode them as base64, and decode the output as UTF-8 text. The calls that do this are `open` with mode `"rb"`, `base64.standard_b64encode` and `.decode("utf-8")`.

```python
import base64

with open("earth.pdf", "rb") as f:
    file_bytes = base64.standard_b64encode(f.read()).decode("utf-8")
```